**A locked-down reader and a lead that can double-check**

The two roles in a Claude Managed Agents (beta) research session need different tool access. The `claude-haiku-5-5` worker should be confined to a short list, so its configuration begins with everything disabled and names what is allowed. The `claude-opus-5-6` lead must confirm sources on its own, so it leaves out the `enabled` key, keeps just the permission policy, and explicitly turns on both web tools. Each agent expresses this in its own `agent_toolset_20260401` entry; the lead's, in Python:

```python
{"type": "agent_toolset_20260401",
 "default_config": {"permission_policy": {"type": "auto"}},
 "configs": [{"name": n, "enabled": True} for n in ("web_fetch", "web_search")]}
```